`skills` is a property of the object that the TypeScript SDK sends when creating an agent in Claude Managed Agents (beta). It sits beside `name`, `model` and `system`, and holds skill references: objects pointing at reusable packages of domain expertise. This awaited call builds an agent on `claude-opus-5-6` with the pre-built `xlsx` skill and one custom skill at its latest version.

```ts
const agent = await client.beta.agents.create({
  name: "Financial Agent",
  model: "claude-opus-5-6",
  system: "You are a financial analysis agent.",
  skills: [
    { type: "anthropic", skill_id: "xlsx" },
    { type: "custom", skill_id: "skill_abc123", version: "latest" },
  ],
});
```